`pause` and `archive` both stop the cron schedule of a Claude Managed Agents (beta) scheduled deployment, but only the first can be undone. After `pause`, a call to `unpause` brings the schedule back. After `archive` (raw HTTP `POST /v1/deployments/{deployment_id}/archive`), the schedule is over and the deployment accepts no further modification. The Python SDK calls are below.

```python
client.beta.deployments.pause(deployment.id)    # reversible
client.beta.deployments.unpause(deployment.id)  # undoes the pause
client.beta.deployments.archive(deployment.id)  # terminal
```